Tomasz writes software for a language school, and a teacher wants three practice groups to appear together at the start of class. The Zoom Windows Meeting SDK handles bulk breakout room creation with `IBatchCreateBOHelper`, a Level 4 helper obtained from the breakout room creator, `IBOCreator`. It follows a transaction pattern: begin, add each room to a list, then commit.

```cpp
IMeetingBOController* boCtrl = meetingService->GetMeetingBOController();
IBOCreator* creator = boCtrl->GetBOCreatorHelper();
IBatchCreateBOHelper* batch = creator->GetBatchCreateBOHelper();

batch->CreateBOTransactionBegin();
batch->AddNewBoToList(L"Room 1");
batch->AddNewBoToList(L"Room 2");
batch->AddNewBoToList(L"Room 3");
batch->CreateBoTransactionCommit();
```

The commit creates all three rooms at once. Capitalization differs between the calls: `CreateBOTransactionBegin` has an uppercase `BO`, while `AddNewBoToList` and `CreateBoTransactionCommit` use `Bo`. According to the Zoom plugin's guide, only hosts get a valid creator, so `creator` should be checked for `nullptr`.